`injection_location` is an object on environment variable vault credentials in Claude Managed Agents (beta). Its boolean fields `header` and `body` set which parts of an outbound request receive the secret. Updates to it merge field by field, so this value disables body substitution and leaves `header` unchanged:

```json
{"body": false}
```

For a running session, the update takes effect the same way as a secret rotation. The session's credentials are re-resolved without a restart, and the updated locations apply to its subsequent outbound requests.